Inside a Claude API memory store, each memory is a text document that sits at a path. When an application fetches one of these documents with the beta Retrieve a Memory endpoint, supplying the store's ID and the memory's ID, the response describes that document as a single object. The type name of the object is `BetaManagedAgentsMemory`.